**I'm an admin. How do I roll out a standard Claude Code subagent to the whole company so a repo can't replace it with its own version?**

Deploy it as a managed subagent. A subagent is a specialized assistant that Claude Code delegates tasks to, and organization administrators distribute managed ones by placing Markdown files in `.claude/agents/` inside the managed settings directory.

There is no special format to learn. The files use the same YAML frontmatter as project subagents (kept in a project's `.claude/agents/`) and user subagents (kept in `~/.claude/agents/`).

Name conflicts resolve in your favor. When a project or user subagent has the same name as a managed one, the managed definition takes precedence, so a repository's `code-reviewer` would give way to the `code-reviewer` that you deployed.